# Self-test: removing Claude Tag channels with Terraform

Five short problems cover the channel resource `anthropic_beta_claude_tag_slack_channel` in Anthropic's Terraform provider. The Claude Tag API is in beta, for Claude Enterprise organizations only.

**1. A channel was imported last week, and its block never mentions `deletion_protection`. Someone deletes the block. What happens?**
The plan fails. Protection defaults to on, imports included, and it covers deleting the block, `terraform destroy` and a changed `slack` argument alike.

**2. A commit sets `deletion_protection = false` and changes `slack`. Does one apply succeed?**
No. The provider consults state for that argument, and state still says `true`. Disabling protection and removing the channel need separate applies.

**3. A removal comes back with `slack_channel_enabled`, though the block doesn't set `enabled`. Why?**
Claude is on in the channel. Confirm it by reading `settings.enabled` from the channel's data source with `include_inherited = true`, the argument that reports settings after inheritance. Then apply `enabled = false` and try the removal again.

**4. A removal returns a `400` without an error code. Is `enabled = false` worth trying?**
It won't help. The channel has a setting that stops the API from removing it. Stop managing the channel in Terraform, and have an organization owner remove it in claude.ai.

**5. Under a restricted compliance configuration, such as zero data retention, Claude is on in a channel that is due for removal. Should the first apply turn Claude off?**
No. The API refuses setting changes under such a configuration, along with channel setup and Bundle attachment. It accepts the removal while Claude is on, so `enabled` stays untouched.